A coding-tutor platform unlocks more abilities as a student advances. Until now it has ended the conversation and started over with a differently configured agent whenever a learner reaches the GitHub unit.

Claude Managed Agents can change this within a session. `sessions.update()` can replace `agent.tools` and `agent.mcp_servers`, the list of MCP (Model Context Protocol) servers that the agent connects to. The session has to be `idle` at that moment. The change is a session-local override that doesn't touch the agent object, so the shared tutor definition stays as it was. Because the call replaces those lists, send the complete set that the session should have.

Credentials are the exception. `vault_ids`, which attaches the vaults that store MCP credentials, is create-only and can't be changed this way. The platform should attach the vault with the GitHub credential when it first creates the session.